Hotel guests text a concierge bot for things like pool hours, and replies lag. The bot uses Claude Opus 4.8 with adaptive thinking enabled through `thinking: {type: "adaptive"}`, and its system prompt has swollen to cover every hotel policy. The model thinks even on trivial questions.

Large or complex system prompts can make Claude Opus 4.8 think more often than a developer wants. The triggering of adaptive thinking is steerable, so prompt guidance can rein it in:

```text
Thinking adds latency and should only be used when it will meaningfully improve answer quality — typically for problems that require multistep reasoning. When in doubt, respond directly.
```

After adding this text, the developer should measure its effect on performance, checking both the quick questions and the harder itinerary requests.